`aws-external-anthropic:GetEnvironment` reaches beyond the environment record at `GET /v1/environments/{id}`. On Claude Platform on AWS, this IAM action also authorizes three reads of the work attached to a Claude Managed Agents environment:

```text
GET /v1/environments/{id}/work
GET /v1/environments/{id}/work/{work_id}
GET /v1/environments/{id}/work/stats
```

One `GET` route under `/work` is excluded. `GET /v1/environments/{id}/work/poll` maps to `ProcessEnvironmentWork`, so a principal holding only `GetEnvironment` can inspect work and its stats but cannot poll for it.